"The expanding toolkit" was one of the sessions at Code w/ Claude 2026, Anthropic's Code with Claude event. The session has its own page on claude.com, and that page offers a recording of it to watch. Its subject was the set of capabilities that had moved into the model over the preceding year.